**No way to start the EFS bucket connection in the Console?**

An Organization Admin who finds the button absent or unavailable, or who sees **Not available yet** on **Google Cloud Storage**, should turn to the Anthropic account team. The normal start for customer-owned storage in Enterprise Frontier Safeguards (EFS, beta) is short: be in the Anthropic organization whose workspaces will rely on the bucket, open platform.claude.com/data-controls/retention in the Claude Console, and choose **Organization** at the top. On that Data retention page, the button to click is **Connect storage**.